How many decimals a figure shows, and how a negative is written, depends on the type of number. Per-share amounts get 2 decimals, large currency figures get none, and a percentage is shown to 1 decimal place. Parentheses replace the minus sign for anything negative. Above the data, a bold header with a bottom border is followed by a row giving units ($ millions, %, etc.). These are the number format standards of the 3-statement-model skill in Anthropic's GitHub repository anthropics/financial-services.